# How to replace a "strip the old reminder" step in a Claude API tool loop

Some agent loops add a short reminder before each request and delete it before the next one. Prompt caching on the Claude API is a prefix match, so that deletion is a history edit and the cache misses from the reminder's old position onward. Later thinking blocks are invalidated too on Claude Fable 5.2, Claude Mythos 5.2, Claude Fable 5.1, Claude Mythos 5.1, Claude Opus 5.6, Claude Opus 5.5, Claude Sonnet 5.6, Claude Sonnet 5.5, and Claude Haiku 5.5.

1. **Confirm support.** Turn-scoped messages need the beta `mid-conversation-system-clear-at-2026-08-21`. They work on the same models and platforms as mid-conversation system messages (`role: "system"` entries inside `messages`), which excludes Claude Sonnet 5.
2. **Remove the deletion code.**
3. **Append a new reminder after each `tool_result` message**, marked `clear_at: "next_user_message"`, and keep every older copy.
4. **Put the breakpoint on the user turn before the reminder.** The reminder is not cache-eligible, and `cache_control` on it returns a 400.

The end of `messages`, as a JSON fragment:

```json
{"role": "user", "content": [
  {"type": "tool_result", ..., "cache_control": {"type": "ephemeral"}}
]},
{"role": "system", "clear_at": "next_user_message",
 "content": "This app received the following while you were working. Rerun the tests before reporting success."}
```

Each copy is rendered for a single turn. After that it remains in the transcript in a cleared state, where it uses no input tokens yet still belongs to the prefix.

Two models need care. Claude Opus 5.6 might ignore a system message that follows tool results unless the message says where it came from, which is why the example opens with that line. Claude Sonnet 5.5 can ignore reminders that arrive after every tool result, so skip the every-result cadence of step 3 on that model.